**`scroll_amount`**

`scroll_amount` is an optional field (a number or null) on `BrowserScrollInput`, the input of the `scroll` action in the Claude Messages API browser toolset. Its unit is scroll-wheel notches. The minimum is 1, the maximum is 10, and the default is 3. The input below requests the largest allowed amount:

```json
{
  "scroll_direction": "down",
  "target": { "type": "coordinate", "x": 400, "y": 300 },
  "scroll_amount": 10
}
```